# Timeline: MCP handling in Claude Code 2.1.295 and after

The Model Context Protocol (MCP) connects Claude Code to outside tool servers. Several MCP limits and defaults changed across neighboring releases.

**Before 2.1.295.** MCP tool descriptions that the model loaded through tool search were cut at 2,048 characters. MCP transports other than WebSocket already had a 16 MiB message limit.

**Claude Code 2.1.295.**
- The cut for descriptions loaded through tool search rose to 16,384 characters.
- WebSocket (`ws`) MCP servers came under the shared limit: a message larger than 16 MiB is no longer parsed and closes the connection.
- On installs that fetch no flags, claude.ai connectors began to negotiate MCP protocol version 2026-07-28 by default. This setting opts out:

```
MCP_PROTOCOL_NEGOTIATION=legacy
```

- Outside MCP, the release also bounded what subagents load at the start. A subagent preloads at most 32 skills from its `skills` field, each one once, and it can still invoke the others if it has the Skill tool.

**Claude Code 2.1.296.** A separate default limit, covering MCP tool descriptions sent up front and MCP server instructions, went from 2,048 to 4,096 characters. That figure differs from the 16,384 characters that apply to descriptions loaded through tool search.

**A later release.** Cloud session and Remote Control MCP connectors also moved to protocol version 2026-07-28 by default on installs that fetch no flags, with the same `MCP_PROTOCOL_NEGOTIATION=legacy` opt-out.